"Generate guidelines now" and "Resolve open questions first" are two of the next steps that the `discover-brand` skill, in Tribe AI's Brand Voice plugin, has Claude offer after presenting a discovery report of brand materials. The first chains to this command, with the discovery report as its input:

```
/brand-voice:generate-guidelines
```

The second postpones generation, so that the high-priority questions are worked through before any guidelines are produced.